A developer writing recovery code for a travel planner had set a token on the conversation object. An unattended continuation of a cut-off reply then failed. One recovery path repeats the traveler's request, and another swaps in a rewritten history. She is unsure what to do with the token in each.

For a message thread (beta) in the Anthropic Go SDK, the two paths differ. The rule applies after an automatic resume, enabled by `betaresumption.WithResumes` or `ResumeIf` on the client, fails or its stream is left. To repeat a `Send` that had messages, she sets the token on the thread again. If she replaces the history, she clears the token. Trying again starts the call over, so output is billed again and tools can run again.